**The `localSettings` destination in the Claude Agent SDK**

`localSettings` is a `destination` value on a `PermissionUpdate` suggestion, one of the ready-made permission entries that the `canUseTool` approval callback receives in `suggestions` on its third argument. When the callback echoes such a suggestion back in its allow result, through `updatedPermissions` in TypeScript or `updated_permissions` in Python, the rule is written to `.claude/settings.local.json`. Future sessions then skip the approval prompt for tool calls that match the rule.